Diego manages a game studio's Console organization and is scripting a quarterly reshuffle. An accountant should handle billing, two new hires should work as developers, a designer should get the Claude Code role, and a team lead is due to become an administrator.

The Claude API's Update User endpoint, `POST /v1/organizations/users/{user_id}`, covers most of the plan. For Console and API organizations it accepts four roles: `user`, `developer`, `billing` and `claude_code_user`. Diego sends one request per person, each with that member's User ID in the path. The accountant's body is `{"role": "billing"}`, the new hires get `{"role": "developer"}`, and the designer gets `{"role": "claude_code_user"}`.

The team lead's promotion has to come out of the script, since the `admin` role cannot be assigned through the API. The `managed` role is also off Diego's list, because it is a value for Claude Enterprise organizations.